# Three workspaces, three rollouts: a comparison

Attaching a Cloud Storage bucket with the Admin API under Enterprise Frontier Safeguards (EFS, beta) doesn't take effect right away. What happens in the interval depends on the workspace. Consider three on Claude Platform.

| Workspace | Situation | What differs |
| --- | --- | --- |
| A | Not on Legacy Zero Data Retention (ZDR), bucket used by no other workspace | Sealed Safety Data might go to Anthropic-managed storage until the change takes effect. |
| B | Existing workspace on Legacy ZDR, getting its first bucket | Until the change takes effect, Anthropic retains no more of its data than on Legacy ZDR. This exception is for Claude Platform. |
| C | Joins a bucket that another workspace already sends data to | New objects don't show that this change took effect. Ask your Anthropic account team before sending real traffic. |

The test itself uses requests with no sensitive data, sent on Claude Platform with a credential for the workspace, followed by a listing built from the apply command's `bucket_name` and `organization_id`:

```bash
gcloud storage ls gs://<bucket_name>/<organization_id>/safeguards-data/slab/
```

New objects in that folder are evidence of Sealed Safety Data only, not of Transcripts or Safety Cases. Once they appear, allow 10 more minutes with test requests only, because Anthropic's servers pick up the change at different moments.

One more check applies to A, B and C alike. Open the workspace's side panel on the Workspaces page in the Claude Console and confirm that **Case review by** reads **My organization**, which means Anthropic Human Review is off. That switch can take up to 2 hours. If the field reads anything else, contact the account team before real traffic starts.